**Q: What are those "hint" flags I'm supposed to put on MCP tools?**

They are called annotations. Anthropic's mcp-builder skill, found in the anthropics/skills GitHub repository, guides Claude in creating MCP (Model Context Protocol) servers and lists four annotations to set for each tool:

- `readOnlyHint`
- `destructiveHint`
- `idempotentHint`
- `openWorldHint`

Every one of the four takes a true/false value. Setting them is part of the "Implement Tools" step in Phase 2 (Implementation). In that step's per-tool list, annotations come last, after the input schema, the output schema, the tool description and the implementation itself.